**My manager wants zero data loss from this downgrade of self-hosted Claude Managed Agents. Is that realistic, and how would I even find out without breaking something?**

It's realistic only through a redeploy, which means starting the old release against the database that the upgrade migrated. That method keeps every database record, but it depends on the old release accepting the migrated database. Trying it is how you find out: a release that refuses the database doesn't modify it, so you can still fall back to restoring your backup. Temper the promise if the target is 0.16.x or earlier, though. After a redeploy of those releases, sessions that the new release served can fail or end and can lose their `/workspace` files.